**Questions about permission prompts from Claude Code's `sandbox.filesystem.ask`**

*What does the setting do?*
It names paths that need your approval before sandboxed commands use them. It needs Claude Code v2.1.354 or later, may appear in any settings file, and has no default entries.

*When does the prompt appear?*
It appears after Claude finishes responding, and it depends on the blocked command's error naming the path.

*A command was blocked and I was never asked. Why?*
Besides an error that omits the path, some situations block without a prompt. These include `claude -p` runs and entries delivered from the Enterprise Admin Console or from parent settings.

*Claude read a file in a listed folder without asking. Is that a fault?*
Not necessarily, because an `ask` entry leaves several routes open. Claude's file tools are not blocked by it, and neither are commands that run outside the sandbox. Reads also succeed when an applied `allowRead` entry at or inside the path permits them.

*Does the platform matter?*
Yes. On Linux and WSL2, the folder where the session started, or a working directory you added, stays readable when it is at or inside the listed path.

*How long does my approval last?*
It covers the current session. Some prompts offer **always**, and selecting it saves an allow rule.

*Can I undo an "always" approval?*
Open `/permissions` and delete the saved allow rule.